**Four kinds of test in the 3-statement-model skill, compared**

The audit checks in the 3-statement-model skill, found in Anthropic's financial-services repository, do not all pass in the same way.

| Kind | Passing result | Where it is used |
|---|---|---|
| Tie-out | A difference of zero, or matching items | Core linkages, currency |
| Limit | A value within a bound | Net operating loss (NOL) schedule |
| Ordering | Scenarios ranked correctly | Scenario hierarchy |
| Flag | A color is assigned | Credit metrics |

Tie-outs include Closing Cash (Monthly) − Closing Cash (Annual), the retained earnings (RE) roll-forward Prior RE + NI + SBC − Dividends − BS Ending RE, ΔCommon Stock/APIC − Equity Issuance, and Equity Raised (Year 0) − Beginning Equity Capital (Year 1). NI is net income, SBC stock-based compensation, BS the balance sheet and APIC additional paid-in capital; references/formulas.md holds the formula details. The currency check is also about matching: the currency is documented in Assumptions, symbol and scale agree on every tab, and the units row fits the model currency.

Limits dominate the NOL schedule. Utilization cannot exceed 80% of earnings before tax (EBT), described in the skill as the post-2017 federal limitation, so EBT of 100 allows at most 80. The balance cannot drop below zero, a new business opens Year 1 at zero, only negative EBT creates an NOL, and taxable income of zero or less means no tax expense. One tie-out applies too: the deferred tax asset must match the balance sheet.

Ordering tests expect Upside > Base > Downside for net income, EBITDA, free cash flow and margins (GM%, EBITDA%, NI%). Leverage is inverted: Upside < Base < Downside.

Flags grade credit metrics Green, Yellow or Red by covenant threshold, with red flags summarized.